Three forms of emptiness show up in a freshly created agent from the Claude Managed Agents beta, which matters to code that parses the response. In the example response for a coding agent with the pre-built toolset, `null` fills `description`, `multiagent` and `archived_at`. An empty array, `[]`, fills `skills` and `mcp_servers`, and an empty object, `{}`, fills `metadata`. One value grows instead: the `agent_toolset_20260401` entry is echoed with `"default_config": {"permission_policy": {"type": "always_allow"}}`, the policy that applies unless you configure one.